Subframe, a visual design plugin available in the Claude marketplace, lets users build a design system. That system is made of two parts: code-ready headless components and design tokens kept in a theme. The plugin's listing names three examples in connection with those headless components: Radix, shadcn and Base UI.